Seasonal seed catalogs pile up in a garden retailer's shopping assistant, and a cron job removes the outdated ones. The developer would rather give each catalog a lifespan when it arrives, ideally six months.

The Claude Files API offers this through the `expires_in_seconds` parameter of `client.files.upload()` in the Python SDK. It takes a whole number of seconds counted from the upload, from 3,600 (1 hour) to 7,776,000 (90 days). Six months is out of range, so 90 days is the longest choice:

```python
catalog = client.files.upload(
    file=Path("spring_catalog.pdf"),
    expires_in_seconds=7776000,
)
```

The value can't be changed later, so a running catalog's lifespan cannot be extended. Expiry is also not a guaranteed-deletion control. Anyone planning to rely on it for data handling should first read "File expiration" in the Files documentation on platform.claude.com.